**Showing Claude how to handle a hard case**

A three-star coffee review whose entire text is "Meh." gives little to respond to. If an app on Claude Platform will receive difficult messages like that, the prompt can demonstrate the handling you want by presenting such a message together with a good reply to it. When you select the three to five examples for a Claude prompt, make one of them an unusual message for this purpose.